Priya runs training for a logistics firm, and her director has asked which staff have taken the company's Claude courses and how far each person has got. She does not want to ask every employee one by one.

The Claude API has a beta endpoint for this, called List Academy Enrollments. It belongs to the API's beta organization endpoints and is called with an HTTP GET request:

```
GET /v1/organizations/academy/enrollments
```

The endpoint lists the Academy Enrollments of the organization's members. An Academy Enrollment shows one member's progress in one Claude Academy course, so the list covers the ground her director asked about: who in the organization has a record in which course, and their progress there. Priya passes the method and path to the firm's developer and notes that the endpoint is in beta.